Code that ran an agent through the Claude Agent SDK's `query(...)` or `async with ClaudeSDKClient(...)` needs a new entry point in Claude Managed Agents (beta), something you create and then exchange events with. That object is the session. PHP creates one with `$client->beta->sessions->create(...)`, Java and Rust with `client.beta().sessions().create(...)`, Go with `client.Beta.Sessions.New(...)`, C# with `client.Beta.Sessions.Create(...)`, and Python with `client.beta.sessions.create(...)`. The CLI command is `ant beta:sessions create`, and curl uses `POST /v1/sessions`.